Job postings arrive as messy text at a recruiting board, which asks the Claude API for the title, location and salary range. Replies often open with a friendly sentence before the data, so the developer wrote a function that strips everything before the first brace and then tries to parse the rest.

Structured outputs replace that workaround. The feature enforces a response shape defined by a schema, and it is the choice where a free-text answer would come with a preamble or need parsing. A dropped preamble is also fewer output tokens to wait for.

It has a latency cost of its own: a new or changed schema pays a one-time wait while it compiles. A compiled schema stays cached only for a while after its last use, so the developer keeps one stable job-posting schema. The Structured Outputs documentation gives availability and parameters.